**The rounds question in `/claude-api hillclimb`**

The rounds question asks how many rounds of eval iteration on a Claude app should run before the user hears back. It offers three answers: until plateau, one round at a time, or N rounds. Whichever is picked becomes both the stopping condition and the check-in cadence, and the loop runs autonomously between check-ins. The question is framed by the size of one full pass over the eval: N cases × R reps (repetitions) on the chosen model, taking roughly some estimated number of minutes.